**Telling tunnel setup which rule and which organization to use**

Programmatic provisioning of an MCP tunnel on Claude Platform (research preview) depends on knowing whose organization is involved and which Workload Identity Federation rule applies. An operator notes both answers during preparation: the rule's `fdrl_...` ID and the organization ID. They reach the Docker Compose setup container as exported shell variables, set before the run starts along with the host's identity token. The rule ID goes in `ANTHROPIC_FEDERATION_RULE_ID` and the organization ID in `ANTHROPIC_ORGANIZATION_ID`.

```bash
export ANTHROPIC_ORGANIZATION_ID=00000000-0000-0000-0000-000000000000
export ANTHROPIC_FEDERATION_RULE_ID=fdrl_...
docker compose run --rm setup
```